**How old spend data gets removed from the Claude apps gateway**

Once an hour, a sweep in the Claude apps gateway applies the retention windows for its spend data. By default, spend counters last 13 months, the record of limit changes lasts 365 days, and identity data lasts 90 days, while configured caps remain until an admin deletes them through the API. This data lives in six tables. Counters are in `spend` and, from v2.1.316, `pooled_spend`. Caps are in `spend_limits`, changes in `admin_audit`, and identity data in `principal_emails` and, from v2.1.317, `principal_groups`.